**Plain ASCII text that looks already encoded (MCP headers)**

A value such as `"=?base64?literal?="` contains only plain ASCII, yet sending it unchanged in a header would be ambiguous, since it has the shape of an encoded value. A Model Context Protocol (MCP) client on Streamable HTTP (protocol version 2026-07-28) MUST encode it as Base64 anyway, producing `Mcp-Param-Val: =?base64?PT9iYXNlNjQ/bGl0ZXJhbD89?=`. The requirement covers every plain-ASCII value that opens with `=?base64?` and closes with `?=`, a shape known as the sentinel pattern.